**Quarterly checklist: auditing Developer API keys in a Claude Platform organization**

This checklist is for organization admins. It covers Developer API keys, which are secrets made in the Claude Console and sent with requests to call Claude. Admin API keys, which manage the organization, are a separate kind.

**1. Question whether each key is needed.** Keys make sense for tools that demand one and for servers lacking an identity provider. Claude Platform has authentication methods that involve no key, so a workload outside those two cases may be able to drop its key.

**2. List upcoming expirations.** The API keys table in the Console displays when each key expires. For a scripted audit, the Admin API returns `expires_at` per key from both List API Keys and Retrieve API Key. Schedule rotation before those dates.

**3. Flag legacy workspace keys.** A workspace key represents no person and no service account. It functions only inside the workspace where it was made, and archiving that workspace stops it from working. Personal keys and service account keys belong to an identity and can't outlive it. Any integration being built now should use one of those two types.

**4. Review the creation switches.** The Security page (`platform.claude.com/settings/security`) has two settings that an organization admin can turn off:

| Setting | What it governs |
| --- | --- |
| **Allow creating new API keys** | Key creation across the entire organization |
| **Allow creating new API keys in default workspace** | Only keys scoped to the default workspace |